In a budget spreadsheet for a cemetery-records digitizing service, one cell reads "expert called on half of charts," a number the developer simply guessed. The arrangement is an advisor on Claude Managed Agents: an executor model does the task and may consult a stronger model. How often it consults cannot be assumed, because the rate varied widely by executor. In Anthropic's Chartography chart-reading runs, two executors had a Claude Fable 5.1 advisor. A low-effort Claude Opus 5 executor consulted it on 88% of tasks in each of two runs on August 30, 2026. Claude Opus 5.5 at `low` consulted it on 1 of 300 tasks across three runs on September 20, 2026. The developer should replace the guess with a count from a trial of the exact executor and effort level that the service will use.